# Five mistaken beliefs about returning tool results to Claude

In the Claude API, a `tool_use` block is Claude's request to run a client tool, and a `tool_result` block is the application's reply. The beliefs below lead to extra work, rejected requests or unsafe prompts.

**"Every integration needs a hand-built loop."** The SDK's tool runner executes the tools and submits their results on its own. Manual code, which runs each tool and returns results along with any errors, is meant for cases that require custom control over execution.

**"A matching ID is enough, so the result can go anywhere in the history."** Position matters too. The user message with the results must come directly after the assistant message with the calls, and no other message may separate them.

**"A slow tool must finish before its call can be answered."** A `tool_result` accepts an optional `status` field for async tool calls. Using it, the application answers a slow custom tool's call while the tool is still working and sends the output in a later `tool_result` block. The adjacency rule then binds only the call's first block, and subsequent blocks go in later messages. Async calls also place further requirements on the request and the loop.

**"An error about missing results points to a faulty tool definition."** For a message such as "tool_use ids were found without tool_result blocks immediately after", the thing to check is whether the tool results are formatted correctly.

**"Output from my own tool is safe to place anywhere."** The tool may be yours while the content comes from a webpage, an inbound email, a user upload or a third-party API. An attacker able to influence it might plant instructions meant to redirect Claude, a technique known as indirect prompt injection. Such content stays in `tool_result` blocks, not in a `system` prompt or a plain user `text` block.